"Deck and facilitator guide" is the third of four lessons in "AI Fluency for pK-12 Train the Trainer", a course on Claude Academy (academy.claude.com). Its listed length is 30 minutes. The lesson follows "How to use the kit" and precedes "Learner workbook", and it belongs to the course part named "pK-12 Train the Trainer Kit".